How do you change two settings for a single Claude call in C#? The question comes from a developer of a sheet-music catalog, whose import step must send one request to a different address and with its own time limit.

In the Anthropic C# SDK, `WithOptions` accepts a lambda that receives the options and returns the modified ones. A C# `with` expression is a compact way to build that return value:

```csharp
using System;

var message = await client
    .WithOptions(options =>
        options with
        {
            BaseUrl = "https://example.com",
            Timeout = TimeSpan.FromSeconds(42),
        }
    )
    .Messages.Create(parameters);

Console.WriteLine(message);
```

Both overrides sit inside one pair of braces. `BaseUrl` is given as a string and `Timeout` as a `TimeSpan`, 42 seconds in this example. `.Messages.Create(parameters)` is then chained on, with `parameters` being the usual `MessageCreateParams` object. The original `client`, an `AnthropicClient`, is not affected by the call.